**Q: I help run a law school clinic and heard Anthropic has something for end-of-term case transfers between students. What is it?**

That is the `/semester-handoff` skill. It belongs to the legal-clinic plugin, titled Claude for Law School Clinics, in Anthropic's GitHub repository anthropics/claude-for-legal. The skill produces two kinds of document at the end of a semester: a transition memo for each active case and one cohort summary. The aim is that the departing group of students hands its work cleanly to the incoming group. To build them it reads the clinic's deadlines, client communication logs and case history. Like every output of the plugin, the memos are drafts for student analysis and attorney review.